**Q: BLAST gets used everywhere, so surely the bio-research plugin's optimization skill rates it as both widely used and critical?**

No. The Optimization Function Selection skill in Anthropic's bio-research plugin lists BLAST as widely used but not critical. It says BLAST is used in countless projects and is rarely the critical tool, yet it has enormous cumulative impact.

The skill's opposite example is cryo-electron tomography, rated not widely used but highly critical. It describes that technique as too complicated for broad adoption, but able to generate data that's impossible to get otherwise: "When you need it, nothing else works." Both examples illustrate the skill's Technology Development framework, in which a high score on either breadth of use or criticality is sufficient.